A `.claude/skills` directory is picked up by Claude Managed Agents (beta) when it sits at the root of a GitHub repository that a session mounts. Any skills stored there load as part of the mount. Discovery runs once for each session and uses the repository state that was checked out at session start, so edits to the directory later in that session are not discovered by it.